A mobile developer sees `Error: Exit code 1` in Claude Code after Claude searches his project from PowerShell, and he starts to reinstall his search tool. He can stop. When a `grep` or `rg` search matches nothing and shows that message in the PowerShell tool, the search did not fail and no action is needed.

The message can appear when the search is part of a longer command. When `rg` exits with code 1, the first line below shows the error and the second does not:

```powershell
rg foo | Out-Null
rg foo
```

One exception matters if he writes skills, Claude Code's reusable prompt-based workflows. In a skill with `shell: powershell` in its frontmatter, a command that shows this error when Claude runs it counts as failed.